**My streamed novel chapter keeps running into the output cap. We've enabled Resumable Messages, so what should my code look at?**

Look at the `message_delta` event. Resumable Messages is a beta feature of the Claude Messages API, and on a request that enables it, reaching `max_tokens` (the output cap you're hitting) ends the stream with a stop reason. Your handler should then check whether that `message_delta` event has a resumption token. If it does, you can resume the stream. Write this as a conditional, since resuming depends on the token being present. The step applies only when the request itself enabled Resumable Messages.